**Q: We've finished implementing our agent and I'd love to try breaking it before it ships. Does the DataRobot plugin for Claude have anything for that?**

It does. The DataRobot Agent Skills plugin in the Claude marketplace includes `datarobot-agent-assist-simulate`, which is intended for a user who wants to adversarially test, evaluate, or harden an AI agent. The description attaches two conditions: the agent is already implemented, and the work happens before deployment. Your situation meets both.

The skill's description also names phrases that signal it should be used, including swarm simulation, attack testing, persistence testing, and evaluation criteria. Asking for attack testing of your finished agent, for example, matches what `datarobot-agent-assist-simulate` is listed for.